`embd_normalize` below is a Python helper for shortening Voyage AI Matryoshka embeddings (vectors with coarse-to-fine representations, from models that support multiple output dimensions). After the leading dimensions are sliced off and kept, it rescales each row to unit length and raises an error on a zero norm to prevent division by zero. The same steps apply to vectors already in storage.

```python
import voyageai
import numpy as np


def embd_normalize(v: np.ndarray) -> np.ndarray:
    row_norms = np.linalg.norm(v, axis=1, keepdims=True)
    if np.any(row_norms == 0):
        raise ValueError("Cannot normalize rows with a norm of zero.")
    return v / row_norms


vo = voyageai.Client()
embd = vo.embed(["Sample text 1", "Sample text 2"], model="voyage-code-4").embeddings
resized_embd = embd_normalize(np.array(embd)[:, :256]).tolist()  # 1024 to 256
```